**Role-based access controls (RBAC) in single-SKU Claude Enterprise**

Role-based access controls, or RBAC, are how admins govern tool access under the single-SKU consumption model of Claude Enterprise, in which one Claude Enterprise seat replaces Standard and Premium. Seat tiers are no longer used to decide which tools a user can reach. Anthropic recommends that an organization needing to restrict specific users from tools like Claude Code or Cowork configure its RBAC policies before migrating.